Two places need checking when the Claude Tag API says that a newly added repository entry is out of reach of Claude's GitHub App. One is the GitHub organization's connection in claude.ai, and the other is the App's installation. The response names the entries to look up in `error.details.repositories`, so go through all of them. This is the remedy for the status `400` code `repository_not_available`. The API is a beta that only Claude Enterprise organizations can use.